# Questions about forks in Claude Code

**What makes a fork different from other subagents?**
It doesn't start fresh. A fork is a subagent that takes over the entire conversation up to that point. That suits tasks where another subagent would need too much background, and cases where you want to run several approaches side by side from the same starting point.

**I typed `/fork` and got a new background session. Why?**
Unless agent view is turned off, `/fork` makes a copy of the whole session as a new background session. To get a forked subagent, use `/subtask` with a task:

```text
/subtask draft unit tests for the parser changes so far
```

**Why is `/subtask` missing?**
Turning agent view off makes `/subtask` unavailable. With that setup, `/fork` is the command that starts the forked subagent.

**Where do I see a running fork?**
Look below the prompt input. The panel there shows the main session on one row and each fork on its own row. Forks run in the background, so you can continue working.

**The fork's row disappeared. Did I lose the result?**
A successful fork's row is removed, and its result is delivered as a message in the main conversation. Rows of failed or stopped forks stay for 30 seconds, which matches other background subagents.

**Can I run `/compact` while a fork's transcript is open?**
You can, but it compacts the main conversation, so Claude Code asks you to confirm first. `/clear` and `/rewind` get the same confirmation.

**Does `/model` work from that view?**
No. `/model` and `/fast` control the main conversation's model and fast mode, and neither runs while a fork's or subagent's transcript is open.